The Loopio plugin for Claude lists four tools for answer generation:

```
start_generate_answer
get_generate_answer_status
get_generate_answer_result
list_generate_answer_sources
```

Their names refer to starting answer generation, getting its status, getting its result and listing its sources. Loopio's Claude Marketplace listing says users can track progress, review results and see the content sources that answers are drawn from. Loopio is an AI-powered RFP (request for proposal) and proposal response platform.